The Mac behind a community radio station's playout desk is on air all day. Its volunteer developer has added the `mnt` line to `/etc/synthetic.conf` so that a playlist agent can keep listener-request notes, but `/mnt` hasn't appeared, and she expects to wait for an overnight restart.

She can finish now. Memory stores in self-hosted Claude Managed Agents (beta on the Claude API) need a writable `/mnt/memory` for the worker process, and on macOS `apfs.util` with the `-t` option creates the `/mnt` link from that line without a restart:

```bash
sudo /System/Library/Filesystems/apfs.fs/Contents/Resources/apfs.util -t
```

Then she verifies the outcome:

```bash
ls -ld /mnt /mnt/memory
```

Two things confirm success. The first output line ends with `/mnt -> System/Volumes/Data/mnt`, and the second names the worker's user as the owner of `/mnt/memory`. With both in place, she can start the worker.